**Which scopes for creating invites in Claude Enterprise? I assumed `write:members` covers everything.**

It covers the simplest case only. A scope is a permission carried by your Enterprise Admin API key, and `POST /v1/organizations/invites` always needs `write:members`. Two situations add a second requirement, `write:rbac_groups`:

* The invite's `role` is `managed`.
* The request passes a non-empty `rbac_group_ids`, the list of groups that the person joins on accepting.

So an invite with `role` set to `user` and no groups works with `write:members` alone. Change the role to `managed`, or add even one group ID to that `user` invite, and the key must carry both scopes.